A piano-practice companion needs to tell Claude, forty turns in, that the teacher has assigned a new piece. On most deployments it appends a `role: "system"` entry to `messages[]`, known as a mid-conversation system message. One deployment, however, uses a model and platform combination that doesn't support those entries.

The Claude API fallback is a `<system-reminder>` block, which is the instruction written as tagged text inside the user turn:

```json
{"role": "user", "content": [
  {"type": "text", "text": "<system-reminder>The teacher assigned a new piece: the G major minuet.</system-reminder>"},
  {"type": "text", "text": "What should I warm up with?"}
]}
```

For prompt caching it behaves like the system message: the note comes after the history, so the cached prefix is untouched. The drawback is trust. Anything that writes to user-visible input can forge user-turn text, so the `role: "system"` form remains the better choice wherever the model ID and platform allow it.